Ruben is a wedding photographer whose site holds galleries and short highlight films. He is happy for Claude to find his written pages about services and booking, but he wants the pictures and videos themselves left out of Claude web search. Shrinking the images was his first idea, and it made his portfolio look worse.

Rules in robots.txt, which tell crawling bots what files they may not access, solve this without touching quality. Anthropic's search partners only index images and videos that their bots are allowed to crawl, so blocking the media files in robots.txt keeps those bots away from them. Ruben writes rules that disallow his photo and video files and leaves his text pages open. This method applies to images and video. To keep other content types out of Claude web search, he would use an option such as the noindex robots meta tag or password protection.